The CLAUDE.md file of anthropic-sdk-ruby, the repository of the Anthropic SDK for Ruby, sets a rule for the gem's three code surfaces: Ruby with YARD docs in `lib/`, Sorbet signatures in `rbi/` and RBS signatures in `sig/`. Not every hand-written helper has all three yet, so contributors update whichever surfaces exist for the thing they touch. A new public helper gets all three. On documentation, `.rbi` files repeat the YARD prose and `.rbs` files carry none.